To bring an overlong acquisition profile back to 2 pages, the Ownership Snapshot goes first and is dropped entirely. Customer Analysis prose under Revenue Mix then shrinks to 2 sentences max. Third, Valuation Context loses its interpretive paragraph but retains the peer comp table. Fourth comes Precedent Transactions, whose "not available" note stays unless space is critical. Capital Structure next loses its prose while the table remains. Last, Strategic Fit Analysis bullets are compressed to 2-3 sentences max, and the analysis itself is not removed. Each cut is finished before the next begins in this six-step order from the S&P Global tear-sheet skill's Corp Dev (Corporate Development) template.